**A valid customer key that never gets used**

Simone administers a hosted data-cleaning tool built on the Claude Agent SDK, where each research lab brings its own Anthropic API key. One lab's key is valid and correctly passed, yet its sessions run through her company's cloud provider account, left configured from an earlier project.

Provider variables such as `CLAUDE_CODE_USE_BEDROCK` override even a valid tenant key, so they must stay out of the container. Simone removes that variable and checks two other routes. The host's own credentials do not belong in the container either, including saved logins and credentials in managed settings. And if a proxy adds the host's key to requests, that injection must be turned off for tenant sessions.

These steps accompany refusing blank keys before `query()` and setting `ANTHROPIC_API_KEY` to the tenant's key in `env`.